**Jaz Accounting: audience, defaults and context cost**

Jaz Accounting is a plugin in the Claude marketplace, found at claude.com/marketplace/plugins/jaz-accounting. Its tagline is "Fastest way to manage money", and its listing names three groups as the intended users: accountants, finance teams, and the businesses those professionals serve.

The listing describes the plugin's defaults in one line: "IFRS-first, multi-currency, multi-user by default." IFRS stands for International Financial Reporting Standards, a set of accounting standards. The other two terms refer to working in more than one currency and to use by more than one person.

A large part of the description concerns context, meaning the text a model has in view while it works, which is commonly measured in tokens. Jaz Accounting has 358 operations, and the listing states that every one of them is reachable. The extension does not load the whole set at once, however. It lists 3 meta-tools and then loads whichever operations the user needs on demand. By the listing's figures, this design costs about 600 tokens of context, compared with 78KB for loading everything. The two figures are given in different units, tokens for one and kilobytes for the other.

Because the operations are loaded only as they are needed, the listing gives users a direct way to see the whole range. Asking the agent "what can you do?" returns the full map of operations.